Last Friday a brewery group's usage digest arrived as normal; on Monday it is empty, and nobody touched the code or the key. The log holds a 400 of type `invalid_request_error` from Claude Platform's Compliance API:

```text
Compliance API is not enabled for this organization
```

Replacing the key would be wasted effort, since this response means the key is valid. The Compliance API is off for the organization the key belongs to, or for its parent organization. That happens before the API is first enabled, and again if an administrator turns it off later, which fits an integration that worked last week.

The remedy is to enable the Compliance API and then resend the request. Automatic retries change nothing while it stays off. An unrecognized, deactivated or expired key would have produced a 401 instead.